**New to this. If our data sits in our own cloud under EFS, does anything still check for abuse? Who looks at the results?**

Yes, checks continue. Automated safety monitoring is a set of automated systems that search for patterns of misuse across many requests. In Enterprise Frontier Safeguards (EFS, in beta), those systems analyze the data stored in your cloud account, and any findings go to your own team for review. No person sees your content during the automated step, and Anthropic Human Review, the option that lets a small Anthropic team examine findings, is always off with EFS. The monitoring is Anthropic's: you can't add classifiers of your own.